At an advertising agency, an analyst charges Claude spending to campaign cost codes. Work done inside projects is easy to assign. The quick chats that copywriters start outside any project end up in a spreadsheet column named "unassigned," and that column keeps growing.

The Usage and Cost Analytics API gained a matching capability on December 16, 2026. It could break down usage and cost by tag, such as a cost code, across projects and also across the chats and sessions outside them. A report by tag can thus count tagged standalone chats alongside project work for the same campaign.

Two conditions applied at launch: the breakdown was in beta, and it was for eligible Claude Enterprise organizations. The analyst confirms that the agency's organization is eligible before rebuilding the monthly report around tags.